A hospital IT developer wrote a script that pulls a certain clinical finding from patient records at one site. At a second hospital the script comes back empty, though the finding is plainly in the charts. Anthropic's April 8, 2026 article on Carta Healthcare describes this failure. Rules-based systems and natural language processing (NLP) can handle predictable documentation, it says, but clinical documentation isn't consistent enough for them. The same finding may sit in a structured field at one hospital and appear as free text in a clinical note at another. Edge cases multiply and context matters. The developer's task is clinical data abstraction, turning patient records into data for clinical registries, and the article warns that errors there produce flawed quality data that undermines the registry entirely. Carta Healthcare's Lighthouse platform uses Claude to reason across the documentation.